# Code review: Python helpers for Claude Models API entries

The Models API (List Models, `models/list`) lets code query capabilities and token limits. Every available model comes with `max_input_tokens`, `max_tokens` and a `capabilities` object. In these Python helpers, `model` is one entry parsed into a dictionary.

```python
def group(model):
    return model["id"].split("-")[1]

def can_call_tools_from_code(model):
    return model["capabilities"]["server_tools"]["code_execution"]["supported"]

def has_web_fetch(model):
    return model["capabilities"]["server_tools"]["supported"]
```

**Comment 1: `group`.** The model line should not be inferred from `id`. The `line` field names it directly, and Claude Opus 4.5 and Claude Opus 4.6 both report `opus`. Handle `null`, which means the model belongs to no line, and accept unfamiliar values, because Anthropic might add lines.

**Comment 2: `can_call_tools_from_code`.** This reads the wrong flag. `server_tools.code_execution.supported` says that the model accepts at least one version of the code execution tool. Whether code that Claude runs in that tool can call the request's other tools, as in programmatic tool calling, is reported by the top-level `code_execution` capability. Claude Haiku 4.5 reports `true` for the first and `false` for the second, so the helper misreports it.

**Comment 3: `has_web_fetch`.** Remove it. `server_tools` covers web search and code execution only. Its `supported` value is `true` when the model accepts at least one of those two tools, which reveals nothing about web fetch.

Revised version:

```python
def group(model):
    line = model["line"]
    return line if line is not None else "Other"

def can_call_tools_from_code(model):
    return model["capabilities"]["code_execution"]["supported"]
```

The `"Other"` label is the application's own choice.